# Questions to Answer Before Releasing a Zoom Web Component View Integration

The answers below come from the Meeting SDK Web Component View preflight runbook in the Zoom plugin, found under `partner-built/zoom-plugin` in Anthropic's knowledge-work-plugins repository.

**Can the SDK and API names in existing code be trusted?**
They need checking. The runbook warns that these names can drift by version, so current names should be validated against the docs or raw docs before release.

**Is there a schedule to watch?**
Yes. Quarterly version enforcement windows should be re-checked ahead of release updates.

**When is a custom UI appropriate?**
Only after join/start is stable. The runbook's advice is to choose the default/full UI first and move to a custom one afterward.

**What quick tests show that the basics work?**
The runbook lists three probes. Init/auth must succeed before a join or start is attempted. The join/start flow must complete once on the target platform without stale state. Audio, video and share, the core media controls, must respond to the expected events.

**How should the app treat state changes?**
It should tie meeting and session state changes to participant identity and role, and it should deal explicitly with reconnect and waiting-room transitions. To avoid duplicate actions, its callback, promise and event handlers should be idempotent, so that a repeated run does not repeat the effect.

**What must happen on exit?**
The app leaves the meeting and releases SDK resources cleanly, and it removes its listeners and subscriptions as the component or app is torn down.